**Turning on Plan Mode in Claude Code**

Plan Mode, in which Claude Code researches a request and returns a plan without editing your source files, lives in the Shift + Tab menu. That is the same menu used to cycle between permission modes such as Manual, Auto-accept and Auto. To turn Plan Mode on, press Shift + Tab until the status bar shows "plan mode on".